**I see an `ephemeral_1h_input_tokens` field in session usage, so I take it the prompt cache lasts an hour?**

Not by default. Prompt cache entries in Claude Managed Agents (beta) sessions use a 5-minute TTL (time to live) by default. The `cache_creation` object in the session's `usage` reports cache-creation tokens by lifetime, which is why you see both `ephemeral_5m_input_tokens` and `ephemeral_1h_input_tokens`. With the default, back-to-back turns that fall within the 5-minute window benefit from cache reads, and those reduce per-token cost. The price of a cache read depends on the model. You can see how many tokens were read from the cache in `cache_read_input_tokens`.